**Worked example: résumé screening through the first two stages of `aia-generation`**

A lawyer using the ai-governance-legal plugin from Anthropic's anthropics/claude-for-legal repository starts an AI impact assessment (AIA) with the skill's own sample command:

```
/ai-governance-legal:aia-generation "AI résumé screening for HR"
```

The argument describes the use case or system, and a triage result could be passed in its place. Saying "run an AIA" or "assess this AI use case" is meant to trigger the same skill.

**Step 0 asks whether an assessment is needed.** The skill has Claude check the company's trigger criteria in its practice profile, a CLAUDE.md file, and then five further questions regardless. The first asks whether the AI makes or materially influences a decision affecting a person, and employment is one of the named categories, alongside credit, access, pricing and content moderation. The other four cover personal data about individuals, customer-facing use, a third-party model with the company as deployer, and placement in the elevated or high governance tier.

An HR tool may look purely internal, but the skill warns against assuming that internal-only systems are out of scope. Its reason is that most regimes treat employee data as personal data and employee monitoring as consequential.

**Step 1 sets the risk track before intake.** Whether the résumé tool gets the fast or full track depends on this company's `## Use case registry` and `## Governance tiers`, because the skill hardcodes no regime-specific framework. Claude is then to research the risk classification framework for each regime in the company's regulatory footprint. Many regimes, the skill notes, distinguish by risk tier, affected population and decision consequentiality.